The error on Priya's screen reads `token exchange failed with status 401`. She is a backend engineer publishing her company's inventory MCP server, and her browser, her colleagues and her monitoring tool all load the verification file without trouble.

That message is what `mcp-publisher login http` returns when the official MCP Registry (in preview) cannot use the HTTP verification endpoint, `/.well-known/mcp-registry-auth`. It appears even when the file is served correctly to every other client. The useful detail is inside the login error, which carries the Registry's own fetch failure. Examples include:

```text
dial tcp <ip>:443: i/o timeout
HTTP 403: failed to fetch key from ...
HTTP 301: failed to fetch key from ...
```

Priya should read the full error rather than stopping at the 401, since that embedded line reports what happened when the Registry tried to fetch her file.